**The session kept running even though every call to the third-party service failed auth. Shouldn't it have aborted?**

That is the expected behavior in Claude Managed Agents (beta). A vault credential, whether an MCP token or an environment variable secret, is saved exactly as you provide it. Nothing validates it until session runtime, when the agent actually uses it.

An invalid credential then shows up as an authentication error or a downstream error during the session. The error is emitted, but it doesn't block the session from continuing. A session that starts and keeps going is therefore no proof that its credentials are good, and neither is a successful create call. Look at the errors that the session emits to find a bad credential.